A board-game rules referee has two kinds of Claude requests: some send `thinking: {"type": "between_tools"}` and others send no `thinking` field. Claude Opus 4.8 is its backup for declined requests, and the developer wants to know whether backup answers involve thinking.

Under the client-side refusal fallback middleware (beta), neither kind does as written. The middleware generally leaves settings alone, with a single exception: `between_tools` is sent to the fallback model as `disabled`, unless the `thinking` on the fallback entry itself applies. A request without `thinking` gets the fallback model's default, and for Claude Opus 4.8 that default is no thinking.

To keep thinking after the handover, the request should carry this field:

```json
{"thinking": {"type": "adaptive"}}
```

An entry's `thinking` doesn't apply on streaming requests in TypeScript, C#, Java and Ruby, which use only `model` and `speed` from an entry.